A security engineer at a payments company unzips every Claude plugin by hand to learn whether it connects to a server or bundles a command-line program. He only wants a parts list.

The Plugins API, for Claude Enterprise organizations, supplies one in the plugin object's `components` field. It lists the parts of the served version, the version members receive. Each entry has `type`, `name`, and `description`. The `type` is `skill`, `mcp_server`, `command`, `agent`, `hook`, or `cli`, and entries come in that type order, then by name.

What `name` means depends on the type. For an MCP server it is the key in the manifest, for a hook it is the event the hook runs on, and for a CLI it is the executable's name. Those three types always have a `null` `description`. The entire `components` field is `null` when it was not recorded.